**Timeline: from compared bids to a closed decision**

This sequence follows step 13 of the supplier-quote-request skill in Claude for Manufacturing, a plugin in the anthropics/claude-plugins-official repository.

**Stage 1: the recommendation.** Under the rule "Recommend, never award," the skill tells Claude to recommend either one bid per quantity break or a single bid overall. The reasons are given together with the arguments against, and the decision stays with the buyer.

**Stage 2: the saved comparison.** The internal comparison goes to `sourcing-output/bid-comparison.html`, a single file written over the previous run's, with the event reference in the title. If writing a file is impossible, the whole comparison is printed in the reply, in the same order as the page.

**Stage 3: the reply.** The reply names the file's path and gives a short prose summary of the recommendation, the tradeoff, the open requirements and a question about the next step. It has no tables, since the table sits on the page, but it prints each draft supplier email in full between its delimiters because the buyer is the one who sends drafts. Questions about the bids get full answers in the reply.

**Stage 4: the buyer's statement.** A decision exists only once the buyer states it, after the comparison was on screen, naming a supplier on it. Phrases like "Go ahead" and "do what you think" do not qualify, nor does "pick the cheapest" said before any comparison was shown. These get the comparison and the question.

**Stage 5: after recording.** Claude is told to state that no purchase order has been raised and nothing has gone to any supplier. The `## Sourcing events` block on the Open work page moves to status `decided`, and the selection record is saved there as `sourcing/<event-id>/decision.txt`.

**Stage 6: notes, if requested.** Award and regret notes are drafts, one per supplier, each put through the outbound check. Regret notes omit the winning price and name.